Diego works on a small laptop with a short terminal window. The model list never fits on screen, and adjusting his Claude Code preferences means arrowing through row after row.

Fullscreen rendering, a research-preview mode of the Claude Code CLI, lets him use the mouse for both, provided his version is recent enough. From Claude Code v2.1.271, he can open the `/config` panel, scroll its settings list with the mouse wheel, and click a setting's value to change it.

From v2.1.280, the wheel also scrolls any select or multi-select menu holding more options than it displays at once, like the `/model` list in his cramped window. The pointer has to be over the menu's options for the wheel to scroll that list.